**Q: I'm new to this and dread hand-writing a schema for every function that I give Claude on Amazon Bedrock. Is there an easier routine?**

A: A simple four-step process works for any tool function. The JSON schema it produces is the description that tells Claude which arguments the function expects.

1. Write a Python dictionary of all the function's keyword arguments, filled with sample data.
2. Convert that dictionary to proper JSON.
3. Paste the JSON into a free online JSON to JSON Schema converter and let it generate the schema. Remove any `$schema` declarations from the output.
4. Add a detailed description to each property.

The converter infers the structure from your sample data. Put your effort into step 4, which is the most important one, because the descriptions help Claude understand what each argument does.